**Q: Why would the same agent have different capabilities on two self-hosted Claude Managed Agents servers running the same model?**

The servers may use different inference providers. The `inference.provider` value (`anthropic`, `bedrock`, `vertex`, `foundry` or `gateway`) names the backend that answers a server's model calls, and several features depend on it: web tools, inference region, model fallback, fast mode and async tools. Support can also vary by model and region.

A missing feature doesn't always cause an error. For example, an agent on `bedrock` runs without `web_search` and nothing reports it. Before you choose or switch providers, check each feature that you rely on and read the provider's own documentation. If you plan to use risk detection, check the provider against the risk detection availability details as well.